**Trial grades need no special format**

Five test-graded cases for a Claude-powered app don't call for a throwaway format of their own. In the `/claude-api build-eval` workflow they are saved exactly as a complete eval run would be: rows in `results.jsonl`, plus `traces/<id>_rep0.json` files, all under `.claude/hillclimb/<flow>/baseline/`. Pointing the report builder at the flow directory turns those files into something a person can open. A summary is no substitute for it; the review of the pilot takes place in `report.html`.